A team designing a new Model Context Protocol (MCP) feature has three sketches on the whiteboard: send everything in each call, send a pointer to something stored, or hold a connection open. The tech lead wants a principled way to rank them.

SEP-2575, "Make MCP Stateless", created on 2025-06-18, gives three design principles in order of preference:

1. Prioritize statelessness: make each request self-contained whenever possible.
2. Prefer state references: when a fully stateless exchange is not practical, pass references to state in every request.
3. Treat statefulness as a last resort: accept stateful logic and long-lived streaming connections only when nothing simpler solves a critical use case.

The team's sketches rank in that order. SEP-2575 is Final and kept as a historical record; binding requirements come from the current MCP specification.